**Is BusyCal in the Claude marketplace a separate calendar service, or does it hook into the BusyCal app?**

It works with BusyCal itself. BusyCal is listed as a plugin in the Claude marketplace at claude.com/marketplace/plugins/busycal, and the listing describes it in one line: "Manage your calendars, events, tasks, and availability in BusyCal." After you add it with the listing's "Add to Claude" link, Claude can work with those four things, namely calendars, events, tasks and availability, through BusyCal on your Mac.